A lawyer reviewing a cease-and-desist draft needs to know which citations still need checking and where each one originated. For that reason a `[CITE:___]` marker is to be treated as unverified until it has been through a citator run, and the tags attributing citations to their sources remain in place on the draft. Both conventions are notes in the `cease-desist` skill of the IP Counsel plugin, `ip-legal`, found in `anthropics/claude-for-legal`.